**Smallest set of files to ship federation settings in a container image for the Claude SDK?**

One file: `<config_dir>/configs/<profile>.json`. It is non-secret and holds `version`, the `authentication` block, `organization_id`, `workspace_id`, and `base_url`, so your Workload Identity Federation parameters can be built into the image.

```dockerfile
ENV ANTHROPIC_CONFIG_DIR=/opt/anthropic
ENV ANTHROPIC_PROFILE=production
COPY production.json /opt/anthropic/configs/production.json
```

Leave out its counterpart, `<config_dir>/credentials/<profile>.json`. That file is secret: it stores `version`, the cached `access_token`, `expires_at`, and, for interactive sign-in, a `refresh_token`. The SDK writes it with mode `0600`.